**Keeping conversations from leaving GovCloud**

A Claude apps gateway that routes to Amazon Bedrock in AWS GovCloud (US) and also to upstreams elsewhere can send a developer's entire conversation to a non-GovCloud upstream, and nothing announces it. The remedy, available from Claude Code v2.1.314 on the gateway server, is to arrange access so that no developer's groups span both sides: they map only to GovCloud upstreams or only to the others. That arrangement requires every upstream in `gateway.yaml`, with no exceptions, to carry a `groups` list.